**Email to finance: what to budget as our Priority Tier contract runs down**

Hi Dana,

You asked what our Claude API Priority Tier line item pays for and whether next year's plan can include a bigger one.

Priority Tier is a service tier, now legacy, in which Anthropic's API handles our requests ahead of other traffic. We get it through a capacity commitment. In the contract you will find the input tokens per minute we reserved, the output tokens per minute we reserved, the length of the term, and the one model version that the capacity is for. Those four entries make up the whole commitment.

On the term: existing commitments last 1, 3, 6, or 12 months. Ours is the 6-month kind, and we can keep using Priority Tier until its end date.

Please do not pencil in a new purchase. Anthropic no longer sells these commitments. The Messages API, which our product calls, still supports service tiers, but it serves a request at Priority Tier only for an organization that already has a commitment. Without one, our requests run at standard tier, the default, best-effort level. If we need guaranteed capacity after the term, the route is a conversation with sales at https://claude.com/contact-sales.

You also asked whether the research assistant we plan to build on Managed Agents could be charged against this contract. Service tiers are not available in Managed Agents, so Priority Tier does not apply to that project at any point in the term. Keep it out of the Priority Tier figures.

Thanks,
Ilse